**The tunnel edge, `api.anthropic.com` and `routes`: what the host must reach**

The tunnel edge is one of the destinations that a Docker Compose host for MCP tunnels on Claude Platform (research preview) must be able to contact.

| Destination | Requirement |
|---|---|
| Tunnel edge | Outbound 7844, TCP and UDP |
| `api.anthropic.com` | Outbound 443, TCP |
| MCP servers | Running and reachable at the addresses under `routes` |

`routes` is the proxy configuration's map from subdomain to upstream URL. Port 7844 is needed over both protocols, not just one of them.